**New workspace or existing one?**

Launch is tomorrow morning for a real-estate listing writer built on Claude Platform. The developer wants everything stored from launch onward to be covered by her company's own key, and she plans to attach it tonight to the workspace she has used for testing.

Timing matters here. With customer-managed encryption keys (CMEK), your key wraps the data keys that encrypt stored data, and it covers only data written after it takes effect. On Claude Platform and Claude Platform on AWS, a key attached to a workspace already in use can take up to a day to take effect. Data written meanwhile stays under Anthropic's key.

A key attached before a workspace's first request takes effect with that request, which is why Anthropic recommends a new workspace. She should create a fresh workspace, attach the key, and only then send launch traffic to it.